`src/agentpolicy/convert.py` is the openshell-policy reference implementation's workaround for a mismatch in NVIDIA OpenShell 0.1.2, where the gateway wrote both `port` and `ports` on each endpoint and the prover rejected such rules. The file emits one form, and it refuses a rule whose two fields disagree. The project, part of the anthropics/claude-quickstarts repository, expects the upstream fix to take one of two shapes: the gateway emitting a single form, or the prover accepting `port` equal to the single element of `ports`.